During a morning incident, Elena, a systems administrator at a regional bank's IT team, raised a connection limit by editing the config by hand. By evening the old value was back, and nobody admits to reverting it.

The `incident-investigate` checklist in Anthropic's claude-tag-oncall plugin lists this under "Automation undoes manual fixes". A hand-applied config change that vanished within hours usually means that deployment automation re-applied its template over it. The template is the definition that the automation applies, so a value set only by hand is overwritten at the next apply.

The checklist says the durable fix lands in the template, and the manual change only buys time until the next apply. For Elena, editing the live config again would hold only until the automation runs; the new limit has to go into the template to last.